Contract Reasoning, the contracts skill in Anthropic's Claude for Healthcare plugin, ends each answer by asking the user how it was. The feedback the user gives is de-identified and written to an observations log. The user can choose to share that log with the people who maintain the plugin.